Requesting a detailed write-up for every issue nearly tripled what a triage run cost on Claude Sonnet 5. In Anthropic's August 2026 test (20 issues, prompt caching on, mean of three runs at list prices), the long format cost 2.8 times as much as a one-line answer. The two ratios use different baselines: the sixfold rise in output tokens is measured against a two-line answer. The expensive format was the memo instruction, which asked for six headed sections and added "Be thorough and explicit."